**Plain help-center search feeding Claude, nothing specialized. Voyage AI seems to have three similar "4" models. How do they differ?**

Those three are the recommended Voyage AI models for general-purpose embedding, and each favors something different:

- `voyage-4-large` delivers the best quality.
- `voyage-4-lite` has the lowest latency and cost.
- `voyage-4` offers balanced performance.

Pick `voyage-4-large` when finding the right article matters most, `voyage-4-lite` when speed or spend is the constraint, and `voyage-4` when you want a balance of quality and efficiency. Since help-center search is retrieval, also mark each text as a query or a document with `input_type`. In the `voyageai` Python package, that looks like this:

```python
import voyageai

vo = voyageai.Client()
result = vo.embed(["How to reset your password"], model="voyage-4-lite", input_type="document")
```